Eight buckets divide up the time window of a subject such as a job or deploy, and every interval lands in exactly one: working, waiting on its own child tasks, start-up, deliberate waits such as sleeps and backoff, waiting on infra, blocked on a person, stuck or retrying without progress, and unaccounted. Start-up, from submission to the first visible work, is always reported, and time blocked on an approval gate or requested input is reported even at zero. Bucketing follows an opening statement of whether anything is really stuck and as of when. Together these form the null-hypothesis-first verdict of the claude-tag-oncall time chart.